Sixty-four sessions can run a turn at once on a self-hosted Claude Managed Agents server that uses `store.backend: memory` with default limits. An operator who wants a different number, or no cap at all through a value of `0`, edits `limits.max_active_sessions` (`CMA_LIMITS__MAX_ACTIVE_SESSIONS`). Editing that key does nothing for a deployment on `store.backend: postgres`, where concurrency is counted in turns per server and is controlled by `scheduler.max_concurrent_turns`.